**Q: Am I right that `seedance-2.0-i2v` in the QuickDesign CLI can't take several images or any reference audio or video?**

Yes. The QuickDesign skill's model card for Seedance 2.0 Image-to-Video lists a single `--image` input only. It has no `image_urls[]` array for multiple images, no `audio_urls[]`, and no `video_urls[]`. When a job needs more than one product image, the skill relies on `seedance-2.0-r2v`, the reference-to-video model, whose `--reference-image` flag can be repeated. R2V also offers `--reference-audio` for voice continuity across segments, which the i2v model lacks.